Somebody once complained about an answer from a Claude-powered app, and that complaint was filed in a tracker or posted to a channel. The input behind it is often among the most valuable cases an eval can include. When production transcripts are out of reach or not acceptable to the owner, `/claude-api build-eval` looks next to exactly this material: bug reports, support tickets and examples of things that went wrong.